**XML tags separate instructions from data**

XML tags draw a clear line between the different parts of a prompt for Claude. Take a request to analyze 20 pages of sales records. If the records are pasted in with no visible boundary, Claude might have trouble telling the instructions apart from the data it is supposed to analyze. Putting an opening tag before the records and a closing tag after them, such as `<sales_records>` and `</sales_records>`, keeps the data distinct from the instructions around it.